**Q: My connector's token endpoint has to call a couple of slow backend services. What should I look at so Claude doesn't give up on it?**

Start with two places. In the endpoint itself, return the HTTP response headers and body without buffering them behind upstream work. Then look at whatever sits in front of it: a reverse proxy, an API gateway, or a web application firewall (WAF) can hold the response, so confirm that none of them is doing so.

Both checks matter because Claude enforces time limits on a remote MCP server's OAuth endpoints. It waits up to 10 seconds for the token endpoint and up to 30 seconds for refresh token requests, and it treats a missed window as a failure even if the request completes later.